**Q: Odd one: Claude returned an empty string through the Messages API, yet `output_tokens` wasn't zero. How can nothing cost tokens?**

That's expected. `output_tokens` is non-zero even when Claude's response is an empty string, because the counts in the `usage` object don't map one-to-one onto the content you can see. Before the model receives your request, the API transforms it into a format suited to the model. On the way back, the model's output passes through a parsing stage before it becomes the API response. The visible text on either side therefore isn't exactly what gets counted.

Anthropic's API bills and rate-limits by token counts, since tokens represent the underlying cost to its systems. For tracking, rely on the `usage` values instead of estimates made from visible text.